`--resume` and `--continue` change how Claude Code treats the `--agents` flag, which supplies CLI-defined subagent definitions. When either one is on the command line, an inline JSON value for `--agents` isn't checked and the session starts. A value read from a file gets no such exemption: Claude Code checks it on every launch, including resumed and continued ones. The file form is available only with `--print` (`-p`), from v2.1.281.